**Q: The URL is definitely correct, I copied it from my browser, but Claude says it can't access the repository. What's wrong?**

When Claude's GitHub integration can't reach a repository despite a valid URL, the most likely reason is that the repository is private. Follow the link to the Claude GitHub App, where access to private repos is handled.

What you do there depends on your role. A GitHub administrator can grant access directly, and can choose between letting Claude access all repos or only specific ones. If you lack the necessary permissions, use the same app to send a request to the administrators of your GitHub organization. After they approve it, you can sync and access the repository in Claude.